Changing, rotating or deleting a credential that Claude holds in Claude Tag starts on the connector's page, in the **Access from** table. Open **⋮** on the credential's row and pick **Edit**, **Rotate secret** or **Remove credential**. Two of these can be missing. Rotation is offered only for credential types that support it. Removal is absent when a bundle on the **Bundles** tab holds the credential, in which case you delete it from the bundle's page. To tell the cases apart, read the **Set by** column: a bundle name means bundle-held, and **Here** means added directly.